**Isn't the Greptile plugin for Claude Code just a reader for review comments that already exist?**

No, it does more than display existing feedback. Greptile is an AI code review agent for GitHub and GitLab, and its plugin lets a Claude Code user run a Greptile code review on their working branch. One example prompt from the plugin's claude.com marketplace listing is "trigger a new code review on my current branch". The plugin can also search your organization's knowledge base and coding patterns directly from Claude Code. Both capabilities sit alongside viewing and resolving Greptile's pull request comments.